**`hooks module did not load:`**

A Claude Code line that begins with a mod's name, continues with `hooks module did not load:` and ends with a reason means Claude Code couldn't load the mod's hooks module, the code that makes the mod work. One example is top-level code that threw. When the problem is a syntax error, the reason gives the file and the line. Correct whatever error the reason names.